Memory imports in Claude, which bring memories from other AI providers into Claude, work on the web and in Claude Desktop. They are offered on six plans: Free, Pro, Max, Ultra, Team, and Enterprise. One exception applies. Enterprise organizations that use the legacy memory experience, the older version of memory from chats, can't currently import memory.